A car rental counter assistant builds each prompt from four parts: rental terms, vehicle class descriptions, the branch's current lot status with the time, and the customer's question. The developer wants all branches to share the repeated work and must decide where the reusable part ends.

For prompt caching in the Claude Messages API, `cache_control` belongs on the last block whose prefix is identical across all requests meant to share a cache. Timestamps, per-request context and the incoming message are a varying suffix, so the breakpoint (the marked block) goes at the end of the static prefix, never on a varying block. Here that is the vehicle descriptions:

```json
{
  "model": "claude-opus-5-6",
  "max_tokens": 1024,
  "system": [
    { "type": "text", "text": "<rental terms>" },
    {
      "type": "text",
      "text": "<vehicle class descriptions>",
      "cache_control": { "type": "ephemeral" }
    },
    { "type": "text", "text": "<lot status and current time>" }
  ],
  "messages": [{ "role": "user", "content": "Is a minivan available?" }]
}
```